**Q: Does Claude Meetings record audio? Do people know it's there?**

Audio is not saved. When Claude joins a call through Claude Meetings, Anthropic's beta feature for video calls, it saves three things: a transcript, a summary and screen descriptions. As for visibility, Claude appears as a participant and posts a notice in the call's chat when it joins, so the other people in the meeting have two signs of its presence. What remains afterward is that transcript, summary and set of screen descriptions, with no sound recording of the meeting.